Months ago, an administrator at a publishing house decided which models the editors and the data team could each choose. Now she is preparing Claude Desktop on 3P, the setup in which the desktop app runs inference through a third-party provider such as Amazon Bedrock or Microsoft Foundry, and she can't find those rules in the new setup.

They were never copied. Model settings and custom roles in a Claude Enterprise organization stay in that organization, so she sets model access again in the new configuration.

The model picker that users see in the app comes from the `inferenceModels` setting, so she lists the models there. To give editors fewer choices than the data team, she uses a policy in the Enterprise Admin Console, the web-based place for managing settings, which can narrow the picker for each group.